Lena handles IT support for an architecture office. A colleague tells her that Claude "drew a chart right in the chat" and asks her to write a short tip for the staff. She doesn't know what the feature is called or where it runs.

The name to look up in the Claude Help Center is "Custom visuals in chat." It covers Claude's ability to build diagrams, charts, and interactive visuals directly in a conversation.

Her tip should state two limits. First, the feature is in beta on Claude web and desktop. Second, it shouldn't be described as image generation: the visuals are made using HTML and SVG, and Claude doesn't generate photos or illustrations as image-generation tools do.